Each month, an engineering director named Sofia asks team leads to fill in a spreadsheet estimating how much their people used Claude Code and what shipped with it. The numbers arrive late and nobody trusts them.

Her company is on Claude Enterprise, which already reports this. All Claude Code reporting is accessible from Analytics in the Claude admin panel.

For feeding an internal dashboard, the Claude Enterprise Analytics API provides programmatic access. It returns per-user engagement metrics, Claude Code activity (commits, pull requests and lines of code), and usage and cost data.

If the company came from Claude Console, two conditions apply. The API needs a new key created in the Enterprise organization, because Console keys don't carry over, and traffic still running on Console API keys appears only in Console reporting.